A hotel chain's developer is tired of a monthly ritual in which each property manager emails a guess at how much of the Claude bill was theirs. She wants the property management system to label each claude.ai project with a hotel code automatically.

The Admin API for project tags does this. A project tag is a label on a claude.ai project, made of a tag key such as `cost_code` and a value such as `CC-4410`, and reports group usage and cost by it.

Her chain has to meet two conditions: it must be a Claude Enterprise organization, and it must be eligible for this API. If both hold, access is already there, with no setting to enable. The API is in beta. A Claude Console organization breaks down cost by workspace with the Usage and Cost Analytics API instead.